**How to prepare an AWS account for Claude in Amazon Bedrock**

These steps come before a first call to Claude through the Messages API on Amazon Bedrock's `bedrock-mantle` endpoint.

1. **List the models that the application will call.** Amazon Bedrock decides access criteria one Claude model at a time. Every Amazon Bedrock customer can use Claude Fable 5.1, Claude Fable 5, Claude Opus 4.8, Claude Sonnet 5, Claude Opus 4.7 and Claude Haiku 4.5. If your model is not among those six, look up its criteria on the Amazon Bedrock model access page in the AWS console.

2. **Confirm model access.** You need an AWS account in which Amazon Bedrock model access is enabled for each Claude model on your list.

3. **Decide whether to install the AWS CLI.** The CLI is not required. Install and configure it if you want it for managing credentials.

4. **Pick an authentication path.** Three are supported: a Bedrock service role, IAM assumed roles and bearer tokens. The service role is the recommended one and bearer tokens are the least preferred.

5. **Set up the service role, if you follow the recommendation.** Ask an AWS administrator to provision a Bedrock service role and to grant developers `iam:PassRole` on that role's ARN. From then on, Bedrock assumes the role for you when you call the API. This path uses AWS-managed keys and gives the most secure, long-lived access.